**Uploading a Skill with an AWS region and workspace ID**

Three values fill in this Skill upload: a region in the hostname (`$AWS_REGION`), an API key sent as a bearer token (`$ANTHROPIC_AWS_API_KEY`), and a workspace ID sent in the `anthropic-workspace-id` header (`$ANTHROPIC_AWS_WORKSPACE_ID`). The files go as multipart form-data in `files[]`. This is how `POST /v1/skills` is called on Claude Platform on AWS:

```bash
curl https://aws-external-anthropic.$AWS_REGION.api.aws/v1/skills \
    -H 'Content-Type: multipart/form-data' \
    -H 'anthropic-version: 2026-10-21' \
    -H "Authorization: Bearer $ANTHROPIC_AWS_API_KEY" \
    -H "anthropic-workspace-id: $ANTHROPIC_AWS_WORKSPACE_ID" \
    -F 'files[]=@/path/to/file'
```